# Troubleshooting: the type name for a `list` result can't be found

**Symptom.** In a project using the Anthropic TypeScript SDK, a type name guessed for the result of a `list` method turns out to be wrong.

**Cause.** The page types that `list` methods return do not all follow one suffix, and one of them is shared between two methods.

**Fix.** Match the method to its actual type.

- *Academy enrollments.* `client.organization.academy.enrollments.list({ ...params })` lists an organization's Academy enrollments through GET /v1/organizations/academy/enrollments. It sits outside the beta namespace and returns `AcademyEnrollmentsPageCursor`, with no `Beta` prefix.
- *Models (beta).* `client.beta.models.list({ ...params })` calls GET /v1/models and returns `BetaModelInfosPage`, which ends in `Page` rather than `PageCursor`. A single model from `client.beta.models.retrieve(modelID, { ...params })`, GET /v1/models/{model_id}, is a `BetaModelInfo`.
- *Agent versions (beta).* `client.beta.agents.versions.list(agentID, { ...params })` calls GET /v1/agents/{agent_id}/versions. The word "version" is absent from its type: the result is `BetaManagedAgentsAgentsPageCursor`, identical to what `client.beta.agents.list` returns.
- *Sessions (beta).* `client.beta.sessions.list({ ...params })` calls GET /v1/sessions and returns `BetaManagedAgentsSessionsBidirectionalPageCursor`; the easily missed part is `Bidirectional`. One session from `create`, `retrieve` or `update` is a `BetaManagedAgentsSession`.
- *Environment work items (beta).* `client.beta.environments.work.list(environmentID, { ...params })` calls GET /v1/environments/{environment_id}/work and returns `BetaSelfHostedWorksPageCursor`, with the plural `Works`.

**Related slip.** The neighboring `client.beta.environments.work.stats(environmentID, { ...params })` is a different method with a different type. It calls GET /v1/environments/{environment_id}/work/stats and returns `BetaSelfHostedWorkQueueStats`.